`RetentionBucket`, the S3 resource in the Enterprise Frontier Safeguards (EFS) CloudFormation template, has versioning enabled, `BucketOwnerEnforced` ownership and all public access blocked. Default encryption is `aws:kms`, using a symmetric KMS key with rotation enabled. Lifecycle rules expire noncurrent versions under `slab/`, `media/`, `safeguards-data/slab/` and `safeguards-data/media/` after 3 days. Incomplete multipart uploads are aborted after 7 days, and the daily Parquet inventory reports expire after 14 days.

```yaml
- Id: anthropic-slab-noncurrent-expiry
  Status: Enabled
  Prefix: slab/
  NoncurrentVersionExpiration:
    NoncurrentDays: 3
```